**Getting a best answer out of a looping Claude agent**

An agent on the Claude API that keeps looking things up and never commits to a result can be halted after a fixed number of model calls, but halting it silently leaves a lookup half done and the task unanswered. Warning the model one call ahead changes the outcome, because it uses the remaining call to record the best answer it has. The cutoff is a turn cap, and the warning is a last-call message.